The CoCounsel Legal plugin for Claude is not a tool for retrieving the full text of a specific document. It is also not meant for summarizing what a particular statute, regulation or treatise says on its own. Its README illustrates the second exclusion with two questions: "what does the California Evidence Code say about hearsay?" and "what does Wright & Miller say about Rule 11?"